**Q: Is `model_context_window_exceeded` a real stop reason? My handling code doesn't cover it. Which Anthropic Java SDK release knows about it?**

It is real. Version 2.51.0 of the Anthropic Java SDK, released on 2026-07-23, added `model_context_window_exceeded` as a new stop reason, the value that reports why a response ended. It was the only feature listed for that release. Code written against 2.50.0 (2026-07-22) or earlier predates the addition, which may be why your handling has no case for it. Upgrade to 2.51.0 or later, then add a branch for `model_context_window_exceeded` wherever you check stop reasons.